`gcloud services enable` is the command for the first deployment step in the Google Cloud example of Claude apps gateway. It turns on the ten service APIs that the example uses to provision the gateway on Cloud Run or GKE. Run it after selecting the project with `gcloud config set project "$PROJECT_ID"`:

```bash
gcloud services enable \
  aiplatform.googleapis.com \
  artifactregistry.googleapis.com \
  sqladmin.googleapis.com \
  secretmanager.googleapis.com \
  iamcredentials.googleapis.com \
  iam.googleapis.com \
  compute.googleapis.com \
  servicenetworking.googleapis.com \
  run.googleapis.com \
  container.googleapis.com
```